**Why does restock need two skills behind it? What problem is it solving?**

The `restock` skill in Anthropic's Small Business plugin chains two other skills so that reordering finishes in the books. First, `inventory-planner` decides what to buy. Then `ap-processor` stages what that purchase will cost. The skill describes the gap it closes as small and expensive: the reorder gets worked out, the purchase order gets drafted, the email goes to the vendor, and nothing is recorded anywhere. Six weeks later the bill lands, and nobody can tell whether the price or the quantity is right. Chaining `ap-processor` after `inventory-planner` leaves a record for that bill to be checked against.